**What do I get if I leave `transformations` off an image? Chart parsing needs exact pixels, but I also attach a company logo I don't care about.**

Omitting the field means `"oversized_image": "downsize"`, the default, under which Claude resizes oversized images automatically. The setting lives on each image block of a Messages request, and a block is judged by its own value alone. Your two images can therefore travel together with different rules:

```json
[
  {
    "type": "image",
    "source": { "type": "base64", "media_type": "image/png", "data": "..." },
    "transformations": { "oversized_image": "error" }
  },
  {
    "type": "image",
    "source": { "type": "base64", "media_type": "image/png", "data": "..." },
    "transformations": { "oversized_image": "downsize" }
  }
]
```

Make the chart the first block, so the request fails if it would be resized. The logo goes second and may be shrunk freely; dropping its `transformations` object has the same effect.